Should she wait, or press something? A developer at a parking-payments app has just restored the server that approves staff requests to Claude, and Claude still isn't calling it.

Inference hooks, the Claude Enterprise feature behind those calls, has a circuit breaker that stops enforcement after sustained failures of the organization's AI security server. It resets in two ways. The manual way is to fix the server and turn **Enforce verdicts** back on. The automatic way needs no action: Anthropic sends background test requests, and a valid verdict, either allow or deny, resets the breaker and resumes enforcement.

Her choice depends on what happened during the outage. Automatic recovery runs only while the Inference hooks settings are unchanged since the trip. If anyone changed any setting, including rotating the signing secret, the test requests have stopped, and she must turn **Enforce verdicts** back on herself.